**Receiving Zoom meeting events in Node.js**

An app that wants real-time updates about Zoom meetings needs an endpoint to which Zoom can send webhooks, which are HTTP notifications of events. One way to build it is an Express app that parses JSON, exposes the route `POST /webhooks/zoom`, uses Node's `crypto` module, and takes its secret from `process.env.ZOOM_WEBHOOK_SECRET`.

```javascript
app.listen(3000, () => {
  console.log('Webhook server running on port 3000');
});
```

This design, running on port 3000, appears in Step 3 of the use case "Meeting Details with Event Subscription", part of the partner-built Zoom plugin for Claude in anthropics/knowledge-work-plugins.